**Q: Regex matching in SQL: what's the syntax per warehouse?**

`LIKE` is the common ground. BigQuery, Snowflake, PostgreSQL/Redshift, Databricks/Spark SQL and MySQL all support it for string matching, according to the SQL dialect reference in the data-context-extractor skill of Anthropic's data plugin. Regular expressions are written differently in each one:

```
BigQuery               REGEXP_CONTAINS(col, r'pattern')
Snowflake              REGEXP_LIKE(col, 'pattern')
PostgreSQL/Redshift    col ~ 'pattern'
Databricks/Spark SQL   RLIKE
MySQL                  REGEXP
```

BigQuery and Snowflake use function calls that take the column and the pattern, and the BigQuery example puts an `r` before the pattern string. PostgreSQL/Redshift uses the tilde operator. Databricks/Spark SQL uses `RLIKE`, and MySQL uses `REGEXP`.